**I'm new to Zoom's granular OAuth scopes. Some Zoom Phone scopes end in `:admin` or `:master` and some have no ending. Where do the ones without a suffix show up?**

Take three of the Zoom Phone tables in the granular scopes reference of the Zoom plugin, a partner-built plugin in anthropics/knowledge-work-plugins: Call Logs, Call Queues and Carrier Reseller. In Call Queues and Carrier Reseller, every scope ends in `:admin` or `:master`, and no unsuffixed variant appears.

The Call Logs table does include unsuffixed scopes, on the endpoints that act on a user's call logs, call history or AI call summary. Examples are `phone:read:list_call_logs`, `phone:delete:call_log` and `phone:read:ai_call_summary`.